To stop its two automation jobs from overwriting each other's network changes, a freight-brokerage team compares timestamps in a shared spreadsheet before each edit to the addresses allowed to reach Claude. The spreadsheet is often out of date.

The beta IP allowlist endpoint in the Claude Admin API has its own guard. Each read of `/v1/organizations/ip_allowlist` returns `ip_ranges_version`, a value that identifies that stored list. Every `POST` requires it together with `ip_ranges`, the full set of ranges.

Suppose job A writes after job B has read. Job B's version no longer matches the stored list. If B's request would change the list, it returns 409 and saves nothing, so A's edit survives. Job B then reads the list again, applies its own change to the fresh ranges, and sends the result with the version from that new read.